**Plan Review: GitHub Tools for a Claude Chat Assistant**

**Proposal under review.** "Users will ask Claude things like 'What open pull requests are there across all my repositories?' We will call GitHub's API directly from our server and write tools such as `get_repos` and `search_issues`. We are skipping Model Context Protocol (MCP) because we already plan on tool use."

**Comment 1: the requirement is right.** Claude does need tools that access GitHub's API to handle that question.

**Comment 2: the direct route has a cost.** Calling the API directly makes this team the author of every tool definition. An MCP server supplies tool schemas and functions that are already defined, so that implementation work is saved.

**Comment 3: what an MCP Server is.** It is a specialized interface to an outside service. The service implements the data or functionality, and the MCP Server gives access to it by exposing tools, prompts and resources in a standardized way. An MCP Server for GitHub wraps GitHub functionality as a standardized tool set that the application connects to instead of building everything from scratch.

**Comment 4: the stated reason for skipping MCP is mistaken.** MCP and tool use are often confused, but they are different concepts that complement each other. Tool use describes how Claude actually calls tools, and MCP servers provide the ready-made schemas and functions. Planning on tool use does not rule out MCP.

**Requested change.** Revise the plan to connect to an MCP Server for GitHub.